Each night the discontinued quote calculator reappears in Claude's Slack toolkit at a commercial print shop, hours after a developer removes it. The nightly pipeline still has its ID.

Order matters when stopping a plugin that Claude Tag Bundles load into Claude's Slack sessions. With the Claude Tag API (beta, Claude Enterprise organizations only):

1. Delete the ID from every list a pipeline sends, so nothing adds it back.
2. List the organization's Bundles, read each one's plugins, and note which hold the calculator.
3. Update each of those Bundles with a freshly read list minus that ID.
4. Where the API refuses a Bundle that it can't change, remove the plugin from that Bundle in claude.ai.
5. In claude.ai, clear other attachment points that the listing can miss, such as a workspace or channel.

A session that's already running might keep the plugin even then.